Jamal manages equipment for a film crew and wants the email-agent demo (anthropics/claude-agent-sdk-demos) to have an operation that adds a named piece of gear to a stored checklist. He needs to describe the operation and make clear that the item's name is mandatory.

In the demo's UI State and Components System, this is an action: a TypeScript file in `agent/custom_scripts/actions/` that exports a `config` of type `ActionTemplate`. The config has `id`, `name`, `description`, `icon` and `parameterSchema`:

```typescript
// agent/custom_scripts/actions/update-my-state.ts
import type { ActionTemplate, ActionContext, ActionResult } from '../types';

export const config: ActionTemplate = {
  id: 'update_my_state',
  name: 'Update My State',
  description: 'Update the state and show component',
  icon: '📝',
  parameterSchema: {
    type: 'object',
    properties: {
      name: { type: 'string', description: 'Item name' }
    },
    required: ['name']
  }
};
```

The `parameterSchema` lists each parameter under `properties`, and putting `'name'` in `required` marks it as mandatory. The same file also exports the `handler` function that does the work.